Volunteers at a community garage sale text in listings like "blue bike, asking 35 dollars". The Rust app prompts Claude to "answer only in JSON" and then picks the item and price out of the reply text by hand.

Structured outputs, where Claude's reply follows a schema, replace that workaround. With the `schemars` Cargo feature enabled, the beta Anthropic Rust SDK offers `parse()`, which makes Claude reply with JSON matching a Rust type and deserializes it. The type derives `serde::Deserialize` and `schemars::JsonSchema`, and the value is read from `parsed_output`:

```rust
// cargo add anthropic schemars serde --features anthropic/schemars,serde/derive
#[derive(serde::Deserialize, schemars::JsonSchema)]
struct Listing {
    item: String,
    /// Asking price in dollars
    price: f64,
}

let params = MessageCreateParams::builder()
    .model(Model::ClaudeOpus5_6)
    .max_tokens(1024)
    .messages([MessageParam::user("Extract the listing: blue bike, asking 35 dollars")])
    .build();
let reply = client.messages().parse::<Listing>(params).await?;
let Listing { item, price } = reply.parsed_output?;
```